A solo developer on the Max plan maintains a podcast hosting site with Claude Code. Each release follows the same routine of updating dependencies, fixing what breaks, and writing upgrade notes, and she pastes those steps in by hand from a text file.

Three Claude Code changes from May 28, 2026, touched her work. Workflows became available as a research preview for defining and running multistep agentic plans, which suits a repeated release routine like hers. Auto mode was expanded to more users for long-running tasks; the expansion was described as reaching more users, so she should check whether her account has it. Max plan users also began defaulting to fast mode on Claude Opus 4.8, the mode for faster output token generation, so her plan put her on fast mode by default.